**Q: Where's the export in Claude Desktop, and is the file it makes encrypted?**

On the old computer, open the account menu, select **Settings**, and go to **Import & export**. Select **Export**, select **Export** again in the dialog, and choose where to save the zip file. If anything was skipped, the last screen lists it. On Claude for Government, the move needs your organization's permission, Claude Desktop 6.6395.0 or later on both computers, the same operating system, and the same tenant (your agency's deployment).

The zip file is not encrypted, so anyone who has it can read it. Keep it private, carry it to the new computer only in a way your organization allows, and delete every copy once you no longer need it.